Seeing `Remote Control is disabled by your organization's policy` after typing `/remote-control` in Claude Code can point to a gap in your roles, if your Enterprise organization controls access through custom roles. Ask an Owner to review them at **Organization settings > Roles** and grant whatever is absent. To continue local sessions from other devices, your roles together must include the cloud sessions permission as well as the **Claude Code remote control** permission, and having only one of them produces that message.